The chronology skill in the litigation-legal plugin of Anthropic's claude-for-legal repository has a rule for borderline significance calls. Its tags run from 🔴 Key to 🟡 Relevant to ⚪ Background. When an entry sits between 🔴 and 🟡, or between 🟡 and ⚪, Claude is told to choose the lower tag and add this marker inline:

`[SME VERIFY — borderline significance call]`

The marker asks for counsel's judgment, which overrides the skill's call. The stated reasoning is that a chronology that confidently over-tags is less useful than one that surfaces its uncertainty.